# How to work with a user profile in the Anthropic Rust SDK (beta)

These steps use `client.beta().user_profiles()` and the clients nested under it. All of them are beta, each method takes one params value, and awaiting the call yields the type given.

1. **Create the profile.** Call `create(UserProfileCreateParams)`, which sends `POST /v1/user_profiles` and returns `BetaUserProfile`.

2. **Read or change it.** `retrieve(UserProfileRetrieveParams)` sends `GET /v1/user_profiles/{user_profile_id}`, and `update(UserProfileUpdateParams)` sends `POST` to that path. Both return `BetaUserProfile`. To see several profiles, call `list(UserProfileListParams)`, which sends `GET /v1/user_profiles` and returns `Page<BetaUserProfile>`.

3. **Create an enrollment URL.** This method lives directly on the profiles client. `create_enrollment_url(UserProfileCreateEnrollmentUrlParams)` posts to `/v1/user_profiles/{user_profile_id}/enrollment_url` and returns `BetaUserProfileEnrollmentUrl`.

4. **Create an action URL.** This one has its own sub-client, `action_urls()`, whose only method is `create(ActionUrlCreateParams)`. It posts to `/v1/user_profiles/{user_profile_id}/action_urls` and returns `BetaUserProfileActionUrl`.

5. **Read or update the Google data controls.** Chain `.providers().google().data_controls()` after `user_profiles()`. `retrieve(DataControlRetrieveParams)` sends `GET` and `update(DataControlUpdateParams)` sends `POST` to `/v1/user_profiles/{user_profile_id}/providers/google/data_controls`. Each returns `BetaGoogleManagedDataControls`.

6. **Remove the profile.** `delete(UserProfileDeleteParams)` sends `DELETE /v1/user_profiles/{user_profile_id}` and returns `BetaDeletedUserProfile`.

The two URL calls differ in shape, with `enrollment_params` and `action_params` standing for values of the params types above:

```rust
client.beta().user_profiles().create_enrollment_url(enrollment_params).await
client.beta().user_profiles().action_urls().create(action_params).await
```